**Q: I'd like to try the Prior Authorization Review Skill on its sample files. Demo mode skips all the connector calls, doesn't it?**

It skips only one. The Prior Authorization Review Skill in Anthropic's Claude for Healthcare plugin includes sample case files in `assets/sample/`, and using them puts the skill in demo mode. In that mode the NPI MCP lookup, which normally validates provider credentials, is skipped for the sample provider only. All other MCP connector calls, namely ICD-10 and CMS Coverage, execute normally. Demo mode walks through the complete prior authorization workflow using a pre-configured sample case, which is a lung biopsy request.